Leo manages accounts at a travel agency and has to defend every draft to a demanding brand director. A finished paragraph alone does not help him much. He needs to know why it was worded that way and whether anything remains undecided.

The last three steps of the `/brand-voice:enforce-voice` command, from Tribe AI's Brand Voice plugin for Claude Cowork, deal with this. After generating the content and validating it against the brand's do's and don'ts, Claude is instructed to present it with a brief explanation of the brand choices made. It then notes any open questions from the guidelines that affect that content. Finally, it offers to refine the content based on feedback.

Leo can bring the explanation and the open questions to his director, then return with her comments for a refined version.